**Trusting a self-issued signing key during local development**

Testing Anthropic's Python bootstrap reference server for Claude in Office with a fake token calls for accepting a signing key you issued yourself in place of Microsoft's. The server allows this with a guard: in that mode it will not start on any binding other than `127.0.0.1`. Its README adds that the option must never be enabled in a deployed environment. The switch is the `DEV_JWKS_PATH` environment variable.

```bash
DEV_JWKS_PATH=dev_jwks.json python app.py &
```